**I built one shared options object for my browser and desktop toolsets. A teammate says that's wrong. Aren't the two constructors identical?**

Your teammate has a point, because the two beta classes in the Claude Python and TypeScript SDKs accept different sets. The computer toolset class takes just `configs` (which members are enabled), `confirm` (the approval callable) and `tool_configs`, spelled `toolConfigs` in TypeScript (fields for the `tools` entry).

The browser toolset class takes those three plus the URL policy, the file policy and the state report. Give each instance its own options, as this TypeScript snippet with your driver classes does:

```typescript
const browser = new MyBrowser(backend, { urlPolicy });
const desktop = new MyDesktop(display, { confirm });
```